**Which beta header does creating a memory store need?**

To make a new memory store (a workspace-scoped container for agent memories) in the Claude API, the request must carry a beta value. Send `managed-agents-2026-04-01` or `agent-memory-2026-07-22` in `anthropic-beta`; either one meets the requirement. The header is needed because the creation call is still a beta endpoint. That call is Create a Memory Store, an HTTP POST to the path `/v1/memory_stores`.